Henrik, a cloud engineer at a game studio, is used to picking a region for each service he deploys. He looks at the studio's Claude workspace, sees that the setting for where requests run says `global`, and finds that he can't edit it. He considers creating another workspace to get a different value.

That wouldn't help. The studio uses Claude Models on Google Cloud (Anthropic managed), the Claude API operated by Anthropic and billed through Google Cloud. Every workspace in that service has `global` as its default inference geography, and the setting is read-only.

To select a region for inference, Henrik should use Google Cloud's Agent Platform (formerly Vertex AI), which Google manages. Claude Desktop on 3P, the desktop app configured for third-party inference, has its own deployment path for the Agent Platform. If `global` is acceptable, he can stay with the Anthropic-managed provider.